One hundred pages and 20MB are the limits for a PDF attached in Claude Code. To work with a 300-page manual, for example, skip the attachment and have Claude read a range of pages through the Read tool. Alternatively, convert the document to text with a utility such as `pdftotext` and give Claude the path to the output file. Attaching a document beyond either limit results in the `PDF too large` error, which states both maximums.